**Runbook: Enterprise Frontier Safeguards for an organization on Legacy Zero Data Retention**

*Applies to:* organizations on Claude Platform on AWS that have a Legacy Zero Data Retention (ZDR) arrangement and are adopting Enterprise Frontier Safeguards (EFS), which is in beta.

*Why the order matters:* the Claude Console won't let you select the **Enterprise Frontier Safeguards** card for an existing workspace on **Legacy ZDR**. The card has to be chosen while a new workspace is being created, so the bucket comes first.

*Preconditions*

- Your organization has access to EFS.
- Your IAM principal has the IAM permissions for setup.
- You hold the Admin role in the Claude Console. On the **Claude Platform on AWS** service page in the AWS Console, select **Admin** and click **Sign in**. Console links open in the Anthropic organization that the browser is signed in to, so sign in this way first.

*Procedure*

1. Add your Amazon S3 bucket and confirm that it passes **Test setup**.
2. Read the instructions for turning on EFS for a workspace.
3. On the Workspaces page, create the workspace. Select the **Enterprise Frontier Safeguards** card, and pick your bucket under both storage settings. The **AWS region** is fixed from this point on; Anthropic recommends `us-east-2` to avoid network transfer costs but doesn't require it.
4. Optional: create and register your own key, then attach it on the workspace's Data retention page. Attaching a customer-managed key is permanent, disables some features, and can permanently turn on Access Transparency, the record of Anthropic personnel access to covered data.
5. Check the setup.

*Escalation:* contact your Anthropic account team if the card or the bucket can't be selected, or if the Claude Console doesn't finish creating the workspace.